A tenant organizer preparing for a public hearing wants to quote what the city has already committed to paper about housing, with a link others can check. Community Plans, part of the State of Maryland's free Maryland Community Compass platform, holds more than 150 published comprehensive, small-area, and neighborhood plans. Any of them can be searched internally, with a question such as "what does Baltimore City's comprehensive plan say about affordable housing?", and the feature supplies citation-ready PDF URLs. Claude uses the plans through the platform's MCP server, the connection that provides its read-only tools, among them:

```
list_community_plans
read_community_plan
search_community_plan_text
```

After adding the platform to Claude, the organizer can ask that question and use the PDF URL as the citation in written testimony.